Which numbers should a data analyst pull before anyone can report on the team's AI coding assistant? Priya has been handed the telemetry and asked to prepare the inputs, but nobody gave her a list.

The Claude Code ROI report generation prompt in the GitHub repository anthropics/claude-code-monitoring-guide contains a sample metrics JSON that serves as one. It covers sessions, cost, pull requests, session duration, top users, cost per pull request, tokens and their costs, tool usage counts and tool acceptance rates. The quotes are escaped because the JSON sits inside a `claude -p` shell string:

```
{
  \"claude_code_sessions\": 42,
  \"total_cost\": 103.45,
  \"pull_requests\": 23,
  \"avg_session_duration\": \"28.5 minutes\",
  \"top_users\": [\"alice@company.com\", \"bob@company.com\"],
  \"cost_per_pr\": 4.50,
  \"token_usage\": {
    \"input_tokens\": 3245670,
    \"output_tokens\": 2156780,
    \"input_cost\": 32.46,
    \"output_cost\": 70.99
  },
  \"tool_usage\": {
    \"Edit\": 356,
    \"MultiEdit\": 128,
    \"Write\": 73,
    \"Read\": 892,
    \"Bash\": 204
  },
  \"tool_acceptance_rates\": {
    \"Edit\": 0.81,
    \"MultiEdit\": 0.92,
    \"Write\": 0.65
  }
}
```

These values are sample data. Priya adjusts each one to match her team's actual telemetry data. Usage counts cover five tools, while acceptance rates cover only Edit, MultiEdit and Write.